A craft brewery wants its batch-log assistant to hold on to fermentation notes from one brew day to the next. The developer adds Claude's memory tool to the request, then goes looking for the upload endpoint where Anthropic would keep those notes.

Anthropic hosts no storage for the memory tool. The tool is client-side on the Claude API: Claude asks for file operations such as creating, reading, updating or deleting a memory file, and the brewery's application performs each one. The notes live wherever that application puts them, on infrastructure the developer chooses and runs.

The job therefore has two parts. The request declares the tool:

```json
{"type": "memory_20250818", "name": "memory"}
```

The developer also writes a handler for each memory command, backed by files on disk, a database or cloud storage. That handler must reject paths outside `/memories`.